**Q: Our data team is swamped with analysis requests. How might a chain of agents handle them, and where would people still come in?**

A: Anthropic's "Building Effective AI Agents" guide sketches a hypothetical sequential workflow for this. A scoping agent classifies the request as descriptive, diagnostic, predictive or prescriptive and routes it. A data engineering agent then extracts, cleans and prepares the datasets. Next, an analysis agent runs the analysis or flags a complex request for a human data scientist, supplying a detailed handoff package. People can also enter before delivery: results are either automatically validated and approved or queued for review by a senior data scientist. The final outputs then go to stakeholders.